A marketing analyst had a law firm and a factory on the same prospect list and doubted that criteria built for software companies could rank them sensibly. Travis Bryant, Head of US Mid-Market GTM at Anthropic, used a separate five-dimension rubric for such accounts when he scored his book with Claude Cowork. He calls this group industries, meaning everything outside tech, from financial services and healthcare to retail and manufacturing. He names two of the rubric's dimensions. One is knowledge-worker density, which he notes can be very high at law firms and lower in manufacturing, because so many manufacturing employees are on the shop floor. The other is public AI commitments, measured by mentions on the company's open jobs page.